Amara writes mostly Ruby but occasionally touches a Lua config script. Claude Code keeps suggesting a Lua add-on she will never want, yet she would still like suggestions for other languages.

The suggestion is Claude Code's **LSP plugin recommendation** dialog, which offers code intelligence plugins that connect Claude Code to a language server. It has three ways to decline, and they differ in reach:

* **Not now** closes the dialog, and a later session may offer the same plugin again. Pressing **Esc** is equivalent.
* **Never for this plugin** ends the dialog for the named plugin alone.
* **Disable all LSP recommendations** ends it for every language.

Amara has been pressing **Esc**, which explains why the offer returns. When the dialog names `lua-lsp`, she should pick **Never for this plugin**. That leaves Claude Code free to recommend `ruby-lsp` when its conditions are met.